Marisol runs a small architecture firm and has just moved her staff onto a Claude Team plan. One designer asks why a colleague sees settings that she does not, and Marisol assumes something is broken. The difference comes from roles. In a Claude Team or Enterprise plan account, a person's role dictates what that person can see and do. The built-in roles are User, Admin, Owner and Primary Owner, each provisioned with its own set of permissions. All four can create chats and use projects, but inviting members begins at Admin, billing begins at Owner, and provisioning new seats belongs to the Primary Owner alone. To explain the gap between her two designers, Marisol compares their roles. If one needs more access, an Owner or the Primary Owner can modify that person's role.